A company ships a Claude-powered assistant for its payments SDK. The reference files already explain refunds, but transcripts show the agent never opening that part. Reviewers also keep raising the same finding each round, and Ruby questions lag whichever feature the team targets.

In the `/claude-api hillclimb` workflow, which sorts remaining failures by root cause when an eval loop stalls, all three symptoms point to the structural bucket. The artifact is whatever is being tuned, here the reference files. A failure is structural when:

- the content exists in the artifact but the model did not reach it;
- the same review finding recurs across rounds; or
- one dimension, such as a language or a provider, underperforms regardless of the feature being targeted.

Any one of these tells qualifies. They indicate a problem with how the material is organized, so the team should reorganize it instead of writing more about refunds.